**Already have a tunnel? Check it before deploying a release**

An organization with an existing MCP tunnel in claude.ai may have reading to do ahead of deploying a Claude Enterprise tunnel release. Look at that tunnel's page. Is the **Connect tokens** section absent, or is **Beta token** or a **Beta** badge displayed? A yes to any of them marks a research preview tunnel, and the guidance to start with is "Upgrading from research preview".